A model ID format that is not valid for Bedrock cross-region inference profiles turned up in one file of Anthropic's long-horizon coding agent demo. The ID named `claude-opus-4-5` in a non-Bedrock form, lacking the `us.` prefix that the project's other model references carried. LEARNINGS.md in the archived riv2025-long-horizon-coding-agent-demo repository, written for people deploying to a new AWS account, located this value in `docker-compose.yml`.